**The IP Allowlist endpoints in the Claude API (beta)**

The Claude API's beta organization endpoints include an IP allowlist, a list of IP ranges held for an organization. Two operations work on it, and both share one path.

```
GET  /v1/organizations/ip_allowlist
POST /v1/organizations/ip_allowlist
```

The first operation, Get IP Allowlist, reads. It returns the organization's IP allowlist and reports whether that list is enforced.

The second operation, Replace IP Allowlist, writes. It swaps the existing list for the new list in the request, and it does so in one atomic write. Because the request is a replacement, any range that the request leaves out is removed. A caller who wants to add one range and keep the others therefore has to send all of them. The operation changes only the contents of the list: it does not turn enforcement on or off.

Two union types belong to the same beta reference, and each has exactly two variants. `BetaIPAllowlistEnforcement` is either `BetaIPAllowlistEnforcementEnabled` or `BetaIPAllowlistEnforcementDisabled`. `BetaIPAllowlistAdminAccess` is either `BetaIPAllowlistAdminAccessAnyAddress` or `BetaIPAllowlistAdminAccessListedAddressesOnly`.

The list and its enforcement are separate matters. The GET request reports on both, while the POST request affects the list alone and leaves enforcement in whatever state it was in before the call.